**Camera Mode coordinates in the Zoom Apps SDK Layers API**

Camera Mode, the Layers API mode that overlays content on a user's own camera feed, measures positions in raw pixels relative to the `renderTarget` dimensions. The Layers API reference in the Zoom plugin's zoom-apps-sdk skill (GitHub repository anthropics/knowledge-work-plugins) gives the default `renderTarget` as 1280×720 and notes that it is configurable. An app finds the actual values on the object that `zoomSdk.config()` returns, under `config.media.renderTarget.width` and `config.media.renderTarget.height`.

```javascript
const config = await zoomSdk.config({ /* ... */ });
const rtWidth = config.media.renderTarget.width;   // e.g. 1280
const rtHeight = config.media.renderTarget.height;  // e.g. 720
```